**Having every transcript read after the fact**

To get a second look at what your agents did, you can examine sessions once they have gone idle or terminated, working from the events each one recorded. For the Claude Managed Agents beta, this check is optional, and operating it is up to you. Scheduling it is the suggested approach. The safeguard is an offline reviewer, built as an offline review job.